**Can Claude follow my team's own process every time?**

*I run finance ops, and each quarter we do variance analysis in a very particular order. I'm tired of re-explaining it to Claude. Is there anything for this?*

That is what custom Skills are for. A Skill is a folder of instructions, scripts, and resources that Claude loads for a specialized task, and a custom Skill is one that you or your organization create for a specialized workflow or domain-specific job. Your quarterly variance analysis methodology can be written into one so that Claude goes through the same steps on every run. Other typical uses include applying company brand guidelines to presentations, structuring meeting notes in a fixed format, and working through a compliance checklist.